**How do I switch languages in Zoom's web Client View? I only see English.**

In the Zoom Meeting SDK Web Client View, the full-page meeting interface driven by the global `ZoomMtg` object, language is handled through `ZoomMtg.i18n`. The zoom-meeting-sdk-web-client-view skill, part of the partner-built Zoom plugin in Anthropic's knowledge-work-plugins repository, lists four calls, shown here with German (`de-DE`):

```javascript
// Load language
ZoomMtg.i18n.load('de-DE');

// Reload language
ZoomMtg.i18n.reload('de-DE');

// Get current language
ZoomMtg.i18n.getCurrentLang();

// Get all translations
ZoomMtg.i18n.getAll();
```

`load` and `reload` each take a language code. `getCurrentLang` takes no argument and gets the language currently set, while `getAll`, also called without arguments, gets all translations.